**Is there a separate endpoint I call to open a message thread before sending Claude the first message?**

No such call is needed. With message threads (beta) on the Claude Messages API, the opening turn is a normal request carrying the full conversation and system prompt, plus `thread={"type": "create"}`. The API then stores the conversation, Claude's reply included, under the response `id`. In the Python SDK:

```python
reply = client.beta.messages.create(
    model="claude-opus-5-6", max_tokens=16000, cache_control={"type": "ephemeral"},
    system=SYSTEM,
    messages=history + new_messages,
    thread={"type": "create"},
    betas=["message-threads-2026-08-12"],
)
```

Here `SYSTEM` is your system prompt, `history` is your own list of earlier messages (empty for a brand-new chat), and `new_messages` holds this turn's input. Keep `reply.id`, because the next turn continues from it.